# Design note: tracking connector review state next to app review state

Teams that track their rollout of sign-up from your connector should record two reviews, not one. The feature, part of the Sign in with Claude beta and subject to change, adds a **Continue with Claude** dialog box in Claude for people who add a connector. Anthropic reviews the OAuth app that the live server uses, and it reviews connectors too. It can approve the app without approving a connector.

## How the two reviews interact

A review of the app overrides a pending connector request. When a change to the app starts an app review, an open connector review request is canceled. Each connector in that request returns to **Test link only** or **Not approved**.

## Events to record

| Event | Effect on the connector review request | Next action |
| --- | --- | --- |
| An app change starts an app review | The open request is canceled | Request the review again after the app's review ends |
| The Claude Console organization has a data setting such as zero data retention, HIPAA readiness, or a customer-managed encryption key | The request can't be submitted in the Console | Contact Anthropic support |

These are the two cases that stop or cancel a request.

## Consequences for the tracker

- Don't treat "requested" as a state that can only move forward. A connector can fall back to an earlier status through an edit to the app alone.
- After a cancellation, create a follow-up task whose trigger is the end of the app's review. The developer has to make the new request; that is the task's content.
- When a connector that was under review reads **Test link only** or **Not approved**, look at whether the app has entered review since the request was made.